**From an MCP server's prompt to Claude's input**

A client that retrieves a prompt from a Model Context Protocol (MCP) server ends up holding a conversation it can give straight to Claude. The server does the work of inserting the client's arguments, such as a document ID, and what comes back is a set of messages. In a Python client, that ready-to-use conversation is `result.messages`, the return value of the client's `get_prompt` method:

```python
result = await self.session().get_prompt(prompt_name, args)
return result.messages
```